**Cached system prompt invalidated after a tool toggle**

Two consecutive Claude API requests can carry the same system prompt and the same earlier messages and still fail to reuse the cached copies. One cause worth checking is whether the web fetch tool was enabled in one request and disabled in the other. That switch invalidates both the system cache and the messages cache, in either direction. Web search has an identical effect when toggled, so the check applies to both server tools. An application that depends on prompt caching across a long conversation can keep web fetch in one state from the first turn to the last.